Less than 2 points of movement in score gaps, and at most 11% of its value in any cost ratio: these were the changes when Anthropic removed certain problems and recomputed its Claude model comparisons. No comparison reversed, and no tie was broken. The removed problems were the ones where a model judge saw strong signs that task content came from training. Because the unflagged problems might also have been seen, this recall recount on the public SWE-bench Pro benchmark doesn't exclude such an effect.